A retired engineer named Walter phones his granddaughter with a request. He uses Claude on his iPhone to help draft a family history, he wants the paid plan, and he would like her to read out each tap while he follows along.

What he needs is the Claude Pro sign-up inside the Claude app for iOS. She gives him the steps in order:

1. Launch the app and open the side menu.
2. At the bottom left, tap the gear. His initials or his photo may be shown there instead.
3. On the Settings screen, find the "Get more Claude" card and tap "Upgrade."
4. Tap "Get Pro plan."
5. Follow the payment instructions to finish the in-app purchase.

Every step happens inside the app, so Walter can complete the whole sequence during the call.